Every SSH session that a university research group opens from Claude Desktop is refused. The group uses Amazon Bedrock, and its Linux servers keep AWS files in `~/.aws`. The lab's administrator never told Claude Desktop which AWS profile to use.

That omission explains the refusals. With no profile name set and `~/.aws` as the folder, Claude Desktop refuses SSH sessions unless a launcher, a program that the host names to start Claude Code, is the one starting it.

The administrator's first step is to set `inferenceBedrockProfile` to the profile's name in the Claude Desktop configuration. Next comes setting up that profile on each host, for each user who connects to it. Signing in with the host's profile requires Claude Desktop 7.37095.0 or later and a Linux or macOS host.